Kwame's cleanup script deletes and recreates every Kubernetes resource on each deploy. He plans to write a cluster IP address into a certificate and into the hosts entries on his Claude Code runners, and he wonders whether the two habits conflict.

They do. When deploying the self-hosted Agent Proxy (public beta), the proxy that those runners register through, order matters. If the Service's IP address goes in the proxy's listener certificate or in the runners' hosts entries, Kwame creates the Service first. In Anthropic's example, he saves the namespace, ServiceAccount, and Service manifests as `agent-proxy-service.yaml`, applies them, and notes the Service's cluster IP.

He then keeps that Service, because a new Service can get a new address. A changed address would no longer match what the certificate or the hosts entries contain, so Kwame excludes the Service from his cleanup script.